**Q: I was planning to line up Message Batch results with my inputs by position, so the first result goes with the first request. That works, right?**

Don't rely on position. The Message Batches API may give results out of request order. Match them with `custom_id`, the developer-provided ID that you set on each request when calling `POST /v1/messages/batches`.

A `custom_id` must be unique within its Message Batch and 1 to 64 characters long. It has to match this pattern:

```
^[a-zA-Z0-9_-]{1,64}$
```

That allows letters, digits, underscores and hyphens. A value such as `review-0042` or `order_17` is valid, while one containing a space, a period or a slash does not match the pattern.